`create_skills_message` is a Python helper defined inside the Claude Cookbook notebook "Claude Skills for financial applications". It wraps one document generation and takes the `Anthropic` client, a prompt, a skills list and a `prefix`. The helper hands `prefix` on to `download_all_files`, a utility that the notebook imports from its `file_utils` module, and returns two values: the API response and the results of downloading the generated files.

```python
response, results = create_skills_message(
    client, prompt, skills, prefix="portfolio_analysis_"
)
```